The ClickFunnels connector for Claude works, by the account of its marketplace listing, "across every major area of ClickFunnels." Nine areas are named as included in that coverage: funnels, contacts, courses, emails, store, forms, blogs, sites and workflows. The connector is the link between Claude and a user's ClickFunnels account, and it lets the user work with this business data in conversation.